Renaming a Workspace, recoloring it in the Anthropic Console, tagging it, configuring its data residency, and attaching an encryption key or a user profile all go through one Claude API request body in which no field is required. The matching fields are `name`, `display_color`, `tags`, `data_residency`, `external_key_id` and `user_profile_id`. The call that takes them is Update Workspace, at `POST /v1/organizations/workspaces/{workspace_id}`.